**Reading the amount of a new spend limit**

A value of 10000 for a newly created spend limit in Anthropic's Compliance API activity feed means $100, because the feed reports the threshold in USD cents. Divide by 100 before showing the amount in dollars. The number arrives in `limit_usd`, an optional, nullable field whose name suggests dollars. It belongs to the activity logged when an org-level fixed-dollar spend limit is created, `platform_spend_limit_created`, which `GET /v1/compliance/activities` lists.